**`--push-outcome-on-release`**

`--push-outcome-on-release` (variable `SELF_HOSTED_RUNNER_PUSH_OUTCOME_ON_RELEASE`, off by default) is a flag of the Claude Code self-hosted runner, in public beta on Team and Enterprise plans. On a session end that the runner initiates, such as a drain or an idle release, the runner pushes primary session branches with new commits to `origin` before deleting the workspace. The push is best-effort and adds 30 seconds to the shutdown budget. Resuming from those branches requires git 2.29 or later. Restrict push access to `claude/*` refs. Repositories that a `checkout` hook prepared aren't pushed, so snapshot them from the `post-session` hook.